An administrator says the IP allowlist was turned on, yet Anthropic's Compliance API does not report it as `true` for that linked organization. Check whether any range in the list is active. The effective organization settings endpoint describes enforcement rather than the last-stored configuration, so it counts the allowlist as enabled only while it is on and one or more ranges are active. The row that follows this rule is named `ip_allowlist_enabled`.